**Q: What do I actually put in the request body when I save a note into a memory store through Amazon Bedrock?**

The Claude API's beta Create a Memory endpoint on Amazon Bedrock (`POST /anthropic/v1/memory_stores/{memory_store_id}/memories`) has two body parameters:

- `content` is typed as string or null and carries the UTF-8 text of the new memory.
- `path` is a string giving the new memory's location inside the memory store.

A memory is a text document at a path, so these two values say what the document contains and where it lives:

```json
{
  "content": "Release checklist is done through step 3.",
  "path": "/projects/foo/notes.md"
}
```

The memory store itself is identified by `memory_store_id` in the URL, which is why the body has no field for it.